**`client.join()` parameters**

`client.join()` joins a session in the Zoom Video SDK for Web and takes four arguments, according to the Zoom plugin's video-sdk skill in Anthropic's knowledge-work-plugins repository. `topic` is the session name, which must match the `tpc` value in the JWT. `signature` is that Video SDK JWT, obtained from the server. `userName` is the user's display name, and `password` is an optional session password.

```javascript
await client.join(topic, signature, userName, password);
```